Fetching both a Zoom Phone recording and its transcript involves two endpoints that take differently named identifiers. The transcript comes from `GET /phone/recording_transcript/download/{recordingId}`, so the caller supplies a `recordingId`; this operation is `phoneDownloadRecordingTranscript`. The recording itself comes from `GET /phone/recording/download/{fileId}`, which expects a `fileId` instead and carries the operation ID `phoneDownloadRecordingFile`. These paths are recorded in the Phone API reference of the partner-built Zoom plugin in the anthropics/knowledge-work-plugins repository.